Two scores, two confidence intervals and one difference state the result of tuning a Claude-powered app against a fixed eval. Both scores come from held-out test cases, one for the starting version and one for the round that won. Progress on train cases, which were read while choosing changes, can be mentioned as backing but is never the claim. This set of test numbers is the headline of the report that `/claude-api hillclimb` produces when its loop ends.